**Q: Some of the MCP servers my client connects to will drop sessions before others do. How does a mixed fleet work, and why not one version that allows both modes?**

Protocol version negotiation handles it. Under SEP-2567 (created 2026-03-11), a Model Context Protocol client that supports both versions speaks the old protocol to a server that hasn't migrated and the new, sessionless protocol to all the others.

The SEP deliberately avoided shipping a version in which clients support both modes simultaneously, because that would have prevented the caching benefit. A client cannot cache list endpoints such as `tools/list` if any connected server might be session-scoped, meaning that its list could vary by session.